In the middle of a chat about protein interactions, a research assistant named Bao gets a reply saying Claude couldn't reach a website, with a small card beneath it. He would like to fix it without leaving the conversation.

The cause is a new site added by a Claude Science plugin update, which waits until it is allowed. When Claude can't reach such a site, a card may appear under its reply. If it does, Bao can select **Review** on the card and allow the sites. After allowing them, he should wait a minute and then select **Try again**.

His plan decides whether he can do this himself. On Team and Enterprise plans, using **Review** this way requires Owner access, so a member without it needs an Owner to allow the sites.